With the Cube MCP server from the Cube Software listing in the Claude marketplace, Claude can analyze financial performance on data held in Cube. The listing names six kinds of analysis: budget vs. actuals, forecast variance, opex (operating expenses) by department, revenue and margin by product, headcount vs. plan, and cash burn.